Before recommending an add-on to her team, a shared-services lead at a manufacturer wants a full inventory of what comes with it, so she can match each piece to someone's job. The Finance plugin for Claude includes eight skills: audit-support, close-management, financial-statements, journal-entry, journal-entry-prep, reconciliation, sox-testing and variance-analysis. Two of them, audit-support and sox-testing, deal with SOX 404 work. Another two, journal-entry and journal-entry-prep, prepare entries with proper debits and credits. The close-management skill manages the month-end close process, financial-statements generates the income statement, balance sheet and cash flow statement, reconciliation compares general ledger balances with other records, and variance-analysis breaks variances into drivers. She notes for the team that the plugin's outputs should be reviewed by qualified financial professionals before use in reporting or filings.